The Claude Code desktop app changed beneath its interface as well as on the surface in April 2026. For that redesign, Anthropic rebuilt the app under the hood, with reliability and speed as the aims. One visible result concerns output: the app now streams responses as Claude generates them.